**Self-hosted Claude Managed Agents: how do I limit pushes to one branch prefix, or turn them off?**

**Answer:** Both are controlled by `git.allowed_push_refs`, the list of pushable branches in your server's settings file. An entry that ends in `/` covers every branch under it:

```yaml
git:
  allowed_hostnames:
    - github.com
  allowed_push_refs:
    - refs/heads/agent/
```

With `refs/heads/agent/` listed, an agent may push to `agent/fix-tests`, while `main` isn't allowed. To give agents read-only access, leave out `allowed_push_refs` entirely:

```yaml
git:
  allowed_hostnames:
    - github.com
```

Agents can then clone from the allowed host and read the code, but they can't push. Apply the change after you edit the settings file.